**Claude Agent SDK migration for Python projects**

The Claude Agent SDK replaces the Claude Code SDK in a Python project through two pip commands: one removes the old package, and the next installs the new one.

```bash
pip uninstall -y claude-code-sdk
pip install claude-agent-sdk
```

If `requirements.txt` or `pyproject.toml` lists `claude-code-sdk`, that entry must be replaced with `claude-agent-sdk`. The migration then continues with changing imports from `claude_code_sdk` to `claude_agent_sdk` and reviewing the v0.1.0 breaking changes.